To change a file that sits behind a symbolic link, have Claude address the link's target path, not the link. Claude Code won't write to a path that is itself a symlink. An attempt to do so returns an error that names the path and states the remedy: `Refusing to write <path>: it is a symbolic link. Write to the link's target path instead`.